**Q: How does the single-agent-loop-kit work out the size of the baseline run before I approve it?**

Anthropic's kit scales up the token counts measured by the probe, a trial of one cheap and one heavy task. Claude runs:

```bash
python3 <skill folder>/scripts/estimate.py <flow dir> probe --tasks <n> --reps <r> --heavy <k>
```

Here `<flow dir>` is the eval's results folder, and `k` is how many tasks are expected to be like the heavy one. At the check-in, Claude reports that the probe worked and gives the range the script printed, not only the likely figure. It recommends a run size, notes that the estimate rests on two tasks and its count of heavy ones, and asks for a yes to the baseline. The skill warns that a probe of one light task scaled up can be several times too low.